The maker of a sailing-route planner gives a Claude Managed Agents session a marine-forecast key and lists the forecast host on that key. The environment uses `limited` networking and lists only a chart server. Each forecast call fails.

Two layers are involved, and the host is missing from one. On an `environment_variable` vault credential, `networking.allowed_hosts` decides which requests have the real secret substituted for the sandbox placeholder. It does not open network access. Reachability is set on the environment, which needs either `unrestricted` networking or the domain in its own `allowed_hosts`.

The fix is to add the forecast host to the environment's list while leaving it on the credential. The reverse gap fails as well: a domain that the environment allows but the credential omits also breaks the secret-substituted request.